Gaps in Claude for Foundation Models, the beta Swift package for Apple's Foundation Models framework, include these six Messages API features:

- Prompt caching controls (caching is applied automatically, but cache TTL and breakpoint placement are not configurable)
- Stop sequences
- Batch processing
- Files API
- Token counting
- Beta headers

The six are not a complete inventory. Any other feature that has no representation in Apple's provider protocol is likewise unavailable through the package.